# Where does a domain requirement go? A guide for `/scaffold-commerce-agent`

Agents generated by `/scaffold-commerce-agent` (commerce-builder plugin, anthropics/commerce-agents) import their prompt, tools, gates, and executor in Python, so store-specific needs go in designated places. Find the need below.

**Customers search by a dimension particular to the domain.** Carry it in `SearchFilters.attributes` and describe it in `domain_search_notes`. The schema is left unchanged.

**The price depends on the request, a date, or an account.** Say so in `Product.attributes`.

**Several sellers offer the same item.** The backend, the class that calls the store's systems, returns the offer it would sell.

**A shopping agent has conduct rules from its domain.** Write them in `domain_rules`, giving each rule its own prompt bullet. The travel, telecom, and entertainment examples in the repo set this field.

**A merchant agent's guardrails must cover more fields.** Extend `protected_fields`, `price_bearing_fields`, or `listing_update_blocked_fields`. Assigning a tuple to one of these replaces the defaults instead of adding to them.

**A read needs a signed-in customer, but the session is anonymous.** Order history requested by a guest is the typical case. Have the backend raise its own exception, then map it in `domain_error`, the executor hook that translates exceptions, so that the model is told to ask the customer to sign in.

**The surface cannot render UI components.** Leave the presentation tools in place and format every payload as text. That includes `present_suggestions`, which a component-capable UI renders as chips on the composer.